**Preflight checklist before installing an MCP tunnel on Kubernetes**

Several common failures in an MCP tunnel on Claude Platform, a research preview feature, can be caught ahead of time. The list follows the three layers that a request crosses.

**Layer 1: cloudflared's outbound connection to the tunnel edge**

- [ ] `TUNNEL_TOKEN` is present, unexpired and copied exactly.
- [ ] The firewall permits outbound port 7844 to the tunnel edge for TCP and for UDP.

A faulty token and a blocked port are the usual suspects when a tunnel fails to connect. If that happens after installation, read the cloudflared logs before anything else.

**Layer 2: inner TLS from Anthropic to the proxy**

- [ ] The proxy's server certificate is still within its validity period.
- [ ] The certificate's Subject Alternative Name matches `*.<tunnel-domain>`.
- [ ] The CA (certificate authority) that signed it is registered with Anthropic for this tunnel.

These are the same three items to verify if the proxy later logs `tls handshake failed`.

**Layer 3: the proxy's connection to the upstream MCP server**

- [ ] The cluster's Service CIDR, the range from which Services get their addresses, is private.

Some managed Kubernetes distributions allocate that range outside RFC1918, and the proxy's IP validation then refuses the upstream. Test it with:

```bash
kubectl get svc kubernetes -n default -o jsonpath='{.spec.clusterIP}'
```

An answer inside `10.0.0.0/8`, `172.16.0.0/12` or `192.168.0.0/16` passes. For any other address, look up the cluster's Service CIDR and add it to `upstream.allowed_ips`. Setting that list overrides the default, so also enter the private ranges that other upstream servers use.